**Q: A colleague told me Zoom Contact Center has two separate sets of reporting endpoints, one of them labelled legacy. Is that true?**

A: Your colleague is right. The inventory of the Zoom Contact Center API in the Zoom plugin for Claude lists two reporting tags, a tag being a named group of related operations. Reports V2 (CX Analytics) has 11 operations, and Reports (Legacy Reports) has 7, which makes 18 between them. In the tag index of the plugin's `contact-center.md` file, the names are written without a space before the parenthesis, as `Reports V2(CX Analytics)` and `Reports(Legacy Reports)`, which matters if you search the file for them.